Four settings and one kind of tool must come out of a Messages API request that is headed for half-price asynchronous processing on the Claude API. The settings are `stream`, `speed`, `fallbacks` and `max_tokens: 0`. The tool kind is async tools, namely the wait tool or a `tool_result` that has `status`. Vision, tools in general and caching can stay, because the Message Batches API, which does this processing, supports most Messages API features.